Priya maintains a small Node service and lets Claude Code install packages and run tests all afternoon. She realized that these shell commands run with her own reach: by default they can change any file she can edit and connect to any website or server she can reach. She wants the operating system to keep them on a shorter leash.

Bash sandboxing in Claude Code does this. It runs Claude's shell commands in a sandbox, which is a set of limits that the operating system puts on a running program. The feature is off until she turns it on. To enable it, she runs `/sandbox` in Claude Code and chooses a sandbox mode. On Linux and WSL2, two packages must be installed first. Bash sandboxing isn't a security boundary, so it is best understood as a way to catch a command's mistakes.